A schema published by Anthropic does not mean that Anthropic runs the tool. When Claude asks to edit a file (`text_editor`), run a shell command (`bash`), manage scratchpad memory (`memory`), or control a desktop (`computer`) or a browser (`browser`), the application reads a `tool_use` block, carries out the operation in its own code and replies with a `tool_result`. That execution model is identical to the one for user-defined tools. The Claude API groups these five client-executed tools as Anthropic-schema tools.